# How to Investigate a Zoom App Feature That Misbehaves at Runtime

These steps follow the Zoom Apps SDK troubleshooting advice in the Zoom plugin from Anthropic's knowledge-work-plugins repository.

**1. Log what the client supports.** `getSupportedJsApis()` returns `supportedApis`, and the result of `config()` carries three further fields worth printing.

```javascript
// Check supported APIs at runtime
const { supportedApis } = await zoomSdk.getSupportedJsApis();
console.log('Supported APIs:', supportedApis);

// Check what was unsupported after config
const config = await zoomSdk.config({...});
console.log('Unsupported:', config.unsupportedApis);
console.log('Client version:', config.clientVersion);
console.log('Running context:', config.runningContext);
```

**2. Look for your API in `unsupportedApis`.** Finding it there means the Zoom client is old. The user needs to update the client.

**3. Handle missing Collaborate or Layers APIs separately.** The cause is either host privileges or a mismatch of client and version. Read `unsupportedApis` alongside `clientVersion`, make sure the features that the app requires are enabled in the Zoom Marketplace, and run the test as meeting host where host status is required.

**4. Check the connection if messages go missing.** A `postMessage` that never arrives means the app's instances are not connected. Call `connect()` first, wait for `onConnect`, and send only after that.

**5. Retry drawing in camera mode.** `drawImage` fails in camera mode when CEF is not ready. Add a retry with exponential backoff, meaning that the wait grows longer after each failed attempt. The plugin's guide refers readers to its camera-mode example for this.